Preparing a class presentation, a university student sends Claude this message: "I was reading about renewable energy and geothermal energy sounds neat. What countries use it?" What she needs for her slide is a few countries with numbers beside them, yet her message mentions neither a count nor any figures.

Her request should be direct. In a prompt to Claude, that means giving an instruction instead of asking a question, and starting with an action verb. The improved prompt reads:

```
Identify three countries that use geothermal energy. Include generation stats for each.
```

The remark about her reading is gone, the verb "Identify" leads, the number of countries is set at three, and a second instruction asks for the generation stats.